# Comparison: missing permission fields on custom and MCP tool events

Claude Managed Agents (beta) records calls to client-run custom tools as `agent.custom_tool_use` events and calls to tools provided by an MCP server as `agent.mcp_tool_use` events. The MCP event holds `mcp_server_name`, the tool's `name` and its `input`, and its outcome arrives as `agent.mcp_tool_result`, whose `mcp_tool_use_id` points back to the call's id.

Both kinds have an optional `evaluated_permission` (`allow`, `ask` or `deny`) and an optional `evaluation`, which identifies the permission policy behind it. The policy `auto` works the same on either: a nested judgement of type `allow` means the server found the invocation safe to execute without client approval, while type `ask` means it came to no judgement and is holding the invocation for approval, with `reason_code` currently "indeterminate".

The two differ when fields are missing.

| | `agent.custom_tool_use` | `agent.mcp_tool_use` |
|---|---|---|
| `evaluation` absent | `evaluated_permission` is absent, or the call was refused before any policy applied | Only when the call was refused before any policy applied |
| Example of that refusal | Tool removed from the session | Named tool not enabled in the session |
| Permission on that refusal | `deny` | `deny` |
| Older events | Those recorded before custom tools carried a permission policy can lack `evaluated_permission` | Those recorded before `evaluation` existed read as `always_allow` for `allow`, `always_ask` for `ask` |

The last row has a practical consequence for custom tools. A missing `evaluated_permission` grants nothing, and the server may have refused the call. The client holds the tool until a `session.status_idle` event includes the call's id in `stop_reason.event_ids`, and it keeps holding even if that event is slow or never comes.